**What `audio_urls` controls**

`audio_urls` is the audio reference parameter of Seedance 2.0 R2V (reference-to-video). According to the QuickDesign skill's voice-continuity reference, it locks the voice character across the segments of a video, meaning the timbre, pacing and accent feel. It does not dictate what is said. The words of each segment come from that segment's prompt, where they are written as quoted speech.